Breaking work into smaller pieces is shown in two ways in the JIRA-like Canopy app. For a Story, Task or Bug, users tick completion checkboxes in an inline list and type into an "Add sub-task" input. For an Epic, they see its linked stories, tasks and bugs with a progress bar, and attach more through a "Link issue" button. The Canopy build plan, `prompts/canopy/BUILD_PLAN.md` in Anthropic's archived anthropics/riv2025-long-horizon-coding-agent-demo repository, calls these the sub-tasks section and the child issues section of the issue detail panel.